A tech lead named Adaeze keeps a list of things that must never happen in her repository: no writes to the production config directory, no `rm -rf`, and no commits to main. So far the list exists only as written advice, and she wants Claude Code to be held to it.

`PreToolUse` hooks are how Claude Code enforces hard rules that a team needs guaranteed and not merely suggested. Such a hook is a command that runs before a tool call and can block it. All three of her rules fit: blocking writes to a production config directory, blocking bash commands that contain `rm -rf`, and blocking commits to main.

Adaeze configures the hook in `settings.json`. Her command reads the tool name and input as JSON on stdin, and exits with code 2 to block, writing the reason to stderr for Claude.